Ordered from cheapest to most expensive, a million tokens costs $0.25 when read from the prompt cache, $10 when sent as regular input, $12.50 when written to the 5-minute cache, $20 when written to the 1-hour cache and $50 when generated as output. Output is therefore five times the price of input. This is the rate card for Claude Mythos 5.1 (`claude-mythos-5-1`), a model restricted to verified organizations; other Claude models have their own prices.